**Q: Amass patent coverage: still a preview, correct? And what's in it?**

Correct, PatentCore is marked Preview in the Amass Connector's Claude marketplace listing. It is the connector's patent dataset, and Amass gives its size as 16M+ life science patents. Full-text search is available over those patents. The listing says PatentCore also includes CPC/IPC classifications (the Cooperative Patent Classification and International Patent Classification systems), patent families, assignees, inventors and chemical compounds. Patent landscape and freedom-to-operate research is among the workflows that Amass names for the connector, and the matching tools are `search_amass_patentcore_records` and `get_amass_patentcore_record`.